**Briefing: How Anthropic Presents Claude to Software Teams**

Anthropic's coding solutions page, at claude.com/solutions/coding, pitches Claude to developers under the headline "Leading AI for developers." It calls Claude "the not-so-secret advantage for world class engineering teams and software companies." Both phrases are Anthropic's own characterization of its product.

**Team workflows.** Beneath the heading "Scale coding impact, not overhead," Anthropic lists four things that teams can do with Claude:

- Write, test and debug complex software.
- Analyze codebases with what Anthropic calls expert-level reasoning, through GitHub integration.
- Delegate development tasks through computer use.
- Fast-track smarter engineering decisions in a shared workspace.

**Agentic coding in the terminal.** Claude Code is Anthropic's agentic coding product. According to Anthropic, it brings the Fable 5.1 model to the developer's terminal. Claude Code has deep codebase awareness, and it can edit files and run commands directly in the developer's environment.

**Building Claude into applications.** A third offering addresses developers who want Claude's capabilities inside their own apps, with the stated aim of delivering production-grade solutions faster. Anthropic names several means to that end. Its API lets developers customize how Claude fits into a solution, and the Workbench is where they improve and evaluate prompts. Documentation and tooling round out the list, and Anthropic says these rich docs and tools can "turn anyone into an AI developer."

The first two groups concern using Claude to work on a team's own code, while the third concerns shipping Claude as part of a product.